# When a change to a synced plugin takes effect

A plugin that you turn on for your claude.ai account also loads in Claude Code, where it is known as a synced plugin with the id `<name>@synced`. The moment at which a change arrives depends on the kind of session.

## Cowork sessions in the cloud

After you turn a plugin on or off for your account in the middle of a Cowork session that runs in the cloud, carry on in the same session. Start a new session if a few messages have gone by and nothing has changed.

## Terminal sessions

In a terminal, on Claude Code v2.1.273 or later and signed in with a claude.ai account, the sync runs once per start and runs in the background. Two consequences follow.

First, the sync may complete after the session is already open. If it adds or removes a synced plugin in an interactive session, this notice can appear:

```
Plugins changed. Run /reload-plugins to activate.
```

Running `/reload-plugins` in that session loads the change. Ignoring the notice is also valid, and the change then waits for the next time you start Claude Code.

Second, a toggle made on claude.ai while a terminal session is running isn't picked up by that session. Claude Code downloads or removes the plugin at the next start.

## Switching terminal sync off

The `syncClaudeAiPlugins` setting follows a similar rhythm. Setting it to `false` in your user settings, or having your organization set it in managed settings, makes Claude Code stop downloading. The plugins that were already synced are handled at the next start: Claude Code moves them to `~/.claude/plugins/.trash/` and no longer loads them in that machine's terminal sessions.